Exit code 1 at launch, together with an error that names a worktree path, is what Claude Code produces when it can't enter the worktree directory, the separate working copy meant for the session. Two possible causes are worth checking. The directory may have been removed after it was set up. Alternatively, in a setup with custom creation logic, something other than the created directory may have been printed by the `WorktreeCreate` hook.